A cloud engineer at an agricultural equipment maker has a removal command for old key configurations that was written for `api.anthropic.com` with an API key. His team works through Claude Platform on AWS, and he needs the matching form.

On Claude Platform on AWS, the Delete External Key endpoint is called at a regional host, the request is signed with AWS SigV4 using his AWS credentials, and an `anthropic-workspace-id` header is included:

```bash
curl https://aws-external-anthropic.$AWS_REGION.api.aws/v1/organizations/external_keys/$EXTERNAL_KEY_ID \
    -X DELETE \
    -H 'anthropic-version: 2026-10-21' \
    --aws-sigv4 "aws:amz:$AWS_REGION:aws-external-anthropic" \
    --user "$AWS_ACCESS_KEY_ID:$AWS_SECRET_ACCESS_KEY" \
    -H "x-amz-security-token: $AWS_SESSION_TOKEN" \
    -H "anthropic-workspace-id: $ANTHROPIC_AWS_WORKSPACE_ID"
```

The region appears in both the host name and the signing string. The session token travels in `x-amz-security-token`. Deletion is rejected if any workspace still references the config.